**Will an `sk-ant-admin01-...` key work against Enterprise analytics?**

*It's an admin key, so surely it can read everything? I'd rather not manage a second secret.*

It won't work. A key with the `sk-ant-admin01-...` form is a Console Admin API key, and that key type cannot call the Claude Enterprise Analytics API. The Enterprise API needs an Analytics API key, created in claude.ai by the organization's primary owner.

An organization that uses both the Claude Platform and Claude Enterprise can provision both keys. Use the Console Admin API key with the Claude Code Analytics API for daily Claude Code metrics on the Claude Platform side, and the Analytics API key with the Claude Enterprise Analytics API for Enterprise engagement, adoption and cost data. Each API serves its own data.